**My understanding is that on iOS, the Zoom Meeting SDK React Native wrapper settles a promise when I join or start a meeting, and that promise can reject. Do I have that right?**

Yes. According to the native bridge notes in the partner-built Zoom plugin for Claude, `joinMeeting` and `startMeeting` on the iOS bridge call native meeting service methods and then resolve or reject promises. The bridge is the native code that handles calls from the React Native side, so your app should be ready for either outcome from both methods. The notes word the Android behavior differently: there, `joinMeeting` and `startMeeting` resolve numeric result codes.